Two bad branch names hit a sports league's plugin checker on the same day. `fixtures#2` raised an HTTP error. `fixtrues`, a typo, came back as a successful request, and the developer suspected a bug.

Both outcomes are intended on `POST /v1/organizations/plugin_marketplaces/validate_repository` in the Claude Enterprise Plugins API. The `ref` field, a branch name or full 40-character commit SHA, is first checked for form. It earns a `400` when it is empty, runs past 255 characters, contains `..`, or includes anything other than ASCII letters, digits, `.`, `_`, `-`, `+` and `/`. The `#` broke that last rule.

`fixtrues` is well formed, so the request went through. The repository has no such branch, and the report says so: `valid` is `false` and `manifest_error` states that the branch was not found. The checker must handle the `400` and also read `valid`.